A dashboard that reads its numbers straight from the reply to a cancel call can show requests as still in flight. In one sample from Claude's Message Batches API, the batch is in the `canceling` state, `processing` equals 2, and `succeeded`, `errored`, `canceled` and `expired` are each 0. The two requests have not been tallied as `canceled` at that moment. These figures come from the batch object's `request_counts` field.